Claude Fable 5.2 launched on November 9, 2026 under the model ID `claude-fable-5-2`, built for demanding reasoning and long-horizon agentic work. Pricing was $8 USD per MTok (million tokens) of input and $40 USD per MTok of output. It was offered on the Claude API, Amazon Bedrock (`bedrock-runtime`), Claude Platform on AWS, Claude Models on Google Cloud (Anthropic managed), Claude Models on Google Cloud (Google managed), and Claude in Microsoft Foundry. The model required 30-day data retention and wasn't available under zero data retention unless Anthropic expressly authorized it.